**Data handling** is a step in the developer portal when submitting a plugin to Anthropic's directory. The developer answers each of its four questions: whether the plugin reads or stores personal data, whether it sends data to services other than its declared connectors, how long it keeps data, and whether it's intended for people under 18.